The `pre-meeting` skill in the Claude for Financial Advisors plugin has two required inputs: a household name and/or email address, and the timeframe the review covers, which is quarterly, annual or ad hoc. When either one is missing, the skill tells Claude to ask for both before doing anything else, and to default to quarterly if the advisor doesn't care which timeframe applies. The meeting date/time and any specific topics the advisor wants covered are optional, and Claude asks about them only if they are ambiguous.